**What is Tropic in the Claude marketplace, and how do I hook it up?**

Tropic appears in the Claude marketplace on claude.com, under plugins, with the tagline "Save money on Software + AI contracts". You connect it to Claude through the "Add to Claude" option on its listing, which opens in a new tab. Tropic's stated purpose is to let you benchmark what you pay for software and AI against its data on verified technology transactions. The listing names 14 tools that come with it, among them `run_price_benchmark`, `list_contracts` and `get_negotiation_playbook`.